**Worker says the host "must make this mount path writable." Which path, and is the fix the same on my Mac as on our server?**

The path is `/mnt/memory`. When a Claude Managed Agents (beta) self-hosted worker logs `cannot create the memory store's folder` along with `the worker host must make this mount path writable`, the user account running the worker is unable to create directories there. On your server, create the directory and hand ownership to that account:

```bash
mkdir -p /mnt/memory
chown <worker-user> /mnt/memory
```

Your Mac is the exception. macOS has its own host preparation procedure, which you follow in place of these commands. Once the host is fixed, send a `user.interrupt` event to the affected session so its work is queued again and the mount is retried.